An online cooking instructor wants more than trimmed clips. She is asking whether captions, music, graphics and a watermark are within reach of a video editing plugin before she adds it to Claude. The Eddie AI plugin's page in the Claude marketplace lists its tools by name, and seven of them begin with "add_":

- `add_break`
- `add_brolls`
- `add_captions`
- `add_comment`
- `add_graphic`
- `add_music_track`
- `add_watermark`

Four of those names match her wish list: `add_captions`, `add_music_track`, `add_graphic` and `add_watermark`. B-roll, the word in `add_brolls`, means supporting shots. In use, she uploads footage to Eddie, gives Claude the project link and asks in plain words, as in the listing's example "Cut a vertical version with captions."